Whether a Model Context Protocol (MCP) server supports tools, resources, prompts or other features can be read from one place in its discovery reply. A client following specification version 2026-07-28 sends `server/discover` and receives a `DiscoverResult`. The fragment below comes from a server advertising tools and resources, and the field that holds this information is `capabilities`:

```json
"capabilities": {
  "tools": {},
  "resources": {}
}
```